CARM team members at Prosper Global reported large time savings from pilot testing with Claude. CARM, the Community Accountability Reporting Mechanism, collects feedback from the communities the humanitarian organization serves. By their account, analyzing that feedback had taken up to a week and now took about an hour, while a report that once needed 8 hours to produce was done in 30 minutes.